Reviewing a pull request, Dmitri sees that a colleague opens the support chat screen first and wires up the callbacks afterward. He suspects the sequence is wrong and wants a reference to cite. The Zoom plugin in Anthropic's knowledge-work-plugins repository includes a Contact Center Android runbook that gives the lifecycle order for a Zoom Contact Center integration:

1. Initialize the SDK context early.
2. Get the channel service and register listeners/delegates before taking actions.
3. Authenticate or log in where required.
4. Start or fetch the channel UI and handle engagement status transitions.

The colleague's code performs step 4 ahead of step 2. Dmitri asks for the listeners to be registered before the UI starts. The same runbook traces missing events to a listener that was registered too late or detached unexpectedly.